When a Claude Code mod (a plugin whose code runs inside Claude Code) fails to load or is turned away, the user can find out which policy was responsible. `allowManagedHooksOnly`, `disableAllHooks`, and the built-in guard's `allowManagedModsOnly` option each leave a refusal message. Under `allowManagedModsOnly`, an earlier line says the mod's hooks module `loaded`, so the refusal is the line to look for. Starting a session with `claude --debug` in the shell gives access to the place these messages are written, the debug log.